**One app or two while building Linked billing**

Linking a customer's Claude organization can be tried on the very OAuth app that will later serve real customers, since every newly created app begins in testing and has test users for the purpose. Teams that prefer to keep experiments apart can register another app in the Claude Console. Nothing carries over between the two: connections, test users, status and the operator service account that bills customers belong to each app individually. That second registration is the separate test app, and Linked billing (in beta under Claude Platform OAuth) doesn't require it.